# Design note: worktree refusals caused by git metadata Claude Code can't read or resolve

Before Claude Code adopts a directory as an isolation worktree (the separate checkout given to a session or subagent), it checks the directory's git identity. Trouble can sit on either side: in the worktree directory, or in the main checkout, which the messages call the protected checkout.

**Worktree side.** If the candidate directory has a `.git` entry that Claude Code can't read, the result is a refusal. Claude Code does not treat an unreadable entry as a sign that the worktree is safe.

**Main checkout side.** Two endings point away from the worktree:

- `the protected checkout <path> has a .git entry that could not be examined`
- `has git metadata that could not be resolved`

For both, the main checkout's git metadata is the thing to repair. Typical causes are a permissions problem or git's `dubious ownership` refusal on the main checkout's `.git`. Keep the worktree, disregard the closing advice in the message to recreate it, fix the main checkout, and retry.

**A version-specific cause.** Before Claude Code v2.1.302, with git 2.56 or later, the `could not be resolved` ending had an additional trigger. It appeared when the `<path>` printed after `the protected checkout` held a stray `.git` file, meaning a file whose `gitdir:` line named a path that didn't lead to a valid git repository. Recovery has two routes:

1. Update Claude Code and retry.
2. Delete the `.git` file and retry, which applies only when the path on its `gitdir:` line no longer exists.